A trivia-night host app streams Claude's commentary to a screen in a pub. Contestants buzz in quickly, and the app fires off the next turn while the previous commentary is still appearing. Some of those turns fail with a 404 error.

The app runs on a message thread, a beta Messages API feature (header `message-threads-2026-08-12`) in which each turn names the prior response in `previous_message_id`. Threads work with streaming, and the response `id` shows up early, in the `message_start` event. Having the `id` doesn't mean it is ready to use. A continue request sent before the stream's `message_stop` event can return a 404.

The developer should save the `id` at `message_start`, hold any buzzed-in answers in a queue, and send `"thread": {"type": "continue", "previous_message_id": "<previous id>"}` only once `message_stop` has been received.